An `HTTP 403 Forbidden` line from the tunnel client of an MCP tunnel in Claude Enterprise calls for a review of each restriction that your organization uses. Issuing a new token won't clear it.

* **IP allowlist:** If an egress address is missing, ask an Owner to add it.
* **Forward proxy:** Allow WebSocket upgrades.
* **Tenant Restrictions on the forward proxy:** Include the tunnel's organization in any such list.